**Q: Some of our members keep asking for directory connectors. Is there an API on the Claude platform for handling those requests?**

Yes. The Claude platform has a beta Connector Requests API that lets an organization list, retrieve, approve and deny the requests its members make for directory connectors. Its endpoints sit under the path `/v1/organizations/connector_requests`. To act on the request for one particular connector, you put that connector's `directory_connector_id` in the path:

```
GET  /v1/organizations/connector_requests
GET  /v1/organizations/connector_requests/{directory_connector_id}
POST /v1/organizations/connector_requests/{directory_connector_id}/approve
POST /v1/organizations/connector_requests/{directory_connector_id}/deny
```

The first call lists the requests and the second retrieves one. The two `POST` calls approve or deny the organization's Connector Request for that directory connector.